**A chess coach that consults another model on hard positions**

In a chess coaching app, Claude Sonnet 5 explains a student's games and gets guidance from Claude Opus 4.8 on tricky endgames. The developer upgrades the main model to Claude Sonnet 5.6, leaves the helper unchanged, and receives a 400 error.

This setup uses the advisor tool, which is in beta, and the model that gives advice is the advisor. Claude Sonnet 5.6 accepts only these advisors:

- Claude Mythos 5.2, 5.1 and 5
- Claude Fable 5.2, 5.1 and 5
- Claude Opus 5.6, 5.5 and 5
- Claude Sonnet 5.6 itself

Any other choice, including Claude Opus 4.8 or Claude Sonnet 5.5, makes the request fail with a 400 error. Replacing Claude Opus 4.8 with a listed model, such as Claude Opus 5.6, fixes it. The advice returns encrypted in an `advisor_redacted_result` block that the app's code can't read.